**Q: What do I need set up before Claude can look at my past deals for call prep?**

A connected CRM. Claude has to have access to the system where your opportunities live, such as HubSpot or Salesforce, so that it can search those opportunities and pull the deal data. That connection is the required context for sales deal preparation in Claude, because finding and analyzing comparable deals depends on reading your own records. Once HubSpot, Salesforce or a similar CRM is linked, describe your current deal and ask Claude to find similar ones so you can see what has worked in comparable situations.